**Late additions to a pending OAuth app review**

Anthropic is already looking at your OAuth app for signing in with Claude (beta), and a connector still needs to join that review. This may be possible without waiting for the outcome. Test the connector first, and plan for the usual follow-up: the sign-in button goes public once the app is **Active**, and each connector's status needs its own check. Then switch to the default workspace in the Claude Console, open the app's **Settings** tab, and see whether **Connectors** offers **Submit for review**.